To place one kind of information above another in the bar at the bottom of Claude Code, such as the working directory on top and context usage beneath, use one output statement per row. Every `echo` or `print` in the script gets a row of its own. The result is a multi-line status line, shown here in Bash with the `jq` JSON parser:

```bash
#!/bin/bash
input=$(cat)
DIR=$(echo "$input" | jq -r '.workspace.current_dir')
PCT=$(echo "$input" | jq -r '.context_window.used_percentage // 0' | cut -d. -f1)
echo "${DIR##*/}"
echo "${PCT}% context"
```